**Q: Suppose someone captures a grant that a self-hosted Claude Managed Agents deployment signed. What stops them from sending it again later, or to a different authorization server?**

Three claims cover those cases, provided that your authorization server checks all of them on every workload authorization grant (the JWT that the deployment trades for an access token):

- `aud` must hold your own issuer URL, so a grant addressed elsewhere fails.
- `exp` must not have passed, so an expired grant fails.
- `jti` must be new, so a grant that you've already seen fails even with a valid signature and time left before `exp`.

These sit alongside the other required checks, such as the signature and the `typ` header, and don't replace them.